**`does not provide upload-time metadata` in Claude Science**

`does not provide upload-time metadata` is a message that `pip` can show about a package index during a Python install in Claude Science (beta). It means that `pip` can't check how old that index's releases are. Age matters because some installs in Claude Science skip PyPI releases that are less than seven days old, in case one was hijacked. To fix the problem, ask Claude to retry the install.